**How to finish a matter file with the matter-close skill**

The matter-close skill belongs to the litigation-legal plugin in Anthropic's claude-for-legal repository, a plugin built for in-house counsel who manage a portfolio of disputes. Each dispute, called a matter, is identified by a short name called a slug and has its own folder. One file in that folder, `matter.md`, holds the context recorded at intake. These steps cover how the skill has Claude handle that file at closing.

1. **Locate the file.** Its path is `~/.claude/plugins/config/claude-for-legal/litigation-legal/matters/[slug]/matter.md`.

2. **Leave the existing sections alone.** The skill tells Claude not to modify anything already in the file, because the earlier sections are the historical intake. The new material goes at the end.

3. **Draft the closing block.** The template consists of a divider, a dated heading, a resolution summary in one paragraph, and a pointer to the final history entry, where the detail is kept:

```markdown
---

## Closed [YYYY-MM-DD]

[Resolution summary in one paragraph. Pointer to the final history entry for detail.]
```

The history entry it points to is the last one appended to the matter's `history.md`, which records the resolution, final cost, comparison with initial exposure, reserve accuracy and lessons.

4. **Review before anything is saved.** The skill directs Claude to show the user the full close entry and the YAML changes before writing. The YAML changes are the edits to the matter's row in `_log.yaml`, the matter log, such as `status: closed` and the `closed:` and `outcome:` fields. The user therefore sees the proposed record while it is still a draft.